`/focus` controls Claude Code's focus view and works from mobile and web over Remote Control from v2.1.281. It accepts `on` or `off` as an argument, and with no argument it toggles the view. Either form applies to the current session only and leaves your saved selection unchanged.

```text
/focus on
```